**Q: I just added the `anthropic` crate to my Rust project. What's the smallest program that sends Claude a message and prints the answer?**

Set the `ANTHROPIC_API_KEY` environment variable, which `Client::from_env()` reads, and run this with the Anthropic Rust SDK (currently a public beta):

```rust
use anthropic::{
    Client,
    types::messages::{MessageCreateParams, MessageParam, Model},
};

#[tokio::main]
async fn main() -> anthropic::Result<()> {
    let client = Client::from_env()?;

    let params = MessageCreateParams::new(
        Model::ClaudeOpus5_6,
        [MessageParam::user("Hello, Claude")],
        1024,
    );
    let message = client.messages().create(params).await?;

    println!("{}", message.text());
    Ok(())
}
```

The request types come from `anthropic::types::messages`. You build the parameters with the model and the list of messages, await `client.messages().create(params)`, and get the text of the reply from `message.text()`. The call is async, so `main` carries the `#[tokio::main]` attribute and returns `anthropic::Result<()>`.